`workspace_id` and `description` are the two groupings that `/v1/organizations/cost_report` offers. This endpoint belongs to the legacy Usage and Cost API for Claude Console organizations. Passing the first splits costs per workspace, and passing the second splits them per description. The description grouping also adds parsed fields to the response, such as `model` and `inference_geo` (the data residency dimension). One request can carry both:

```text
group_by[]=workspace_id&group_by[]=description
```

For new integrations, the Usage and Cost Analytics API (beta) reports costs with more grouping and filtering dimensions.